The Claude 1 models are retired. Anthropic announced their deprecation on September 4, 2024. Retirement followed about two months later, on November 6, 2024, and that retirement covered the Instant models along with Claude 1. The two dates mark separate events: the September date is the deprecation announcement, and the November date is the retirement itself.